The `sql` tool is how a user inspects a complete run of Contract Reasoning, the contract question-answering skill in Anthropic's experimental Claude for Healthcare plugin. Findings, citations, judgment calls and learned facts from the run all stay queryable through it in the skill's local SQLite database. Nothing else is written: the plan and the answer appear in chat, and the database holds the record of the run.